**Upfront loading and the shorter description limit**

Upfront loading is what happens to any Model Context Protocol (MCP) tool that Claude Code doesn't defer. Such a tool keeps the shorter description limit, 4,096 characters by default from v2.1.296, and not the 16,384 characters allowed for a tool loaded through tool search. Examples include tool search being off, the tool being marked to load upfront, and its server being exempt from deferral.